**Getting the text needed for a memory rollback**

Rolling a memory back in Claude Managed Agents (beta) calls for the complete text held in an earlier snapshot. After picking a `memver_...` ID from the store's version list, a developer requests that snapshot on its own with `GET /v1/memory_stores/{memory_store_id}/memory_versions/{version_id}`, sent with the `agent-memory-2026-07-22` beta header. What comes back is the set of fields shown in the list, together with the full `content` of that version. This operation is named GetMemoryVersion.